**Got this from the Activity Feed on Claude Platform on AWS. Is my request malformed?**

```
400 Compliance API is not enabled for this organization
```

That message points to a setting: the Compliance API is off for your organization. Switch on the **Compliance API** toggle on the Compliance page in the Claude Console, give it about 1 minute, and send the same `GET /v1/compliance/activities` request again.

You'll know it worked when the response is a list. An empty list counts, because any list means the Compliance API is on. Access Transparency's `anthropic_access` events can take up to 2 business days to appear, so an empty list may fill in later.